Version 4.23118.0 is the minimum Claude Desktop release for session export, and both devices involved must meet it. Version 5.11492.0 is the release to reach, before the user signs in, on any device switching from an earlier third-party configuration to the Enterprise Admin Console; releases older than that migrate fewer items. Beyond these minimums, which can change between releases, every device should run the newest Claude Desktop release when a Claude Enterprise organization migrates to Claude Desktop on a third-party provider, also called Claude Desktop on 3P.